`last_revoked_at` and `last_revoked_reason.type` explain a `disconnected` user profile in Claude Platform OAuth linked billing (beta). Both come from `GET /v1/user_profiles/{id}`. The first gives the time that the last connection ended, and the second gives the reason. One example reason is `revoked_by_admin`: a member of the customer's organization with the Admin or Billing role unlinked your app. Another is `revoked_by_app_owner`: your organization or your back end unlinked the customer. These two are examples of reasons.